**Q: I assumed a session budget was a hard stop, so nothing costs anything after the cap. Why did my Managed Agents session with async tools keep adding cost?**

The cap blocks new calls, but it doesn't freeze work that is already open. In a Claude Managed Agents session with async tools (beta, header `managed-agents-2026-04-01`), scripts that are open at the cap can continue, and so can their open calls. Both keep adding to the session's list cost until they end.

Approvals are the other source of activity. A call that you allow while the session is at its cap still runs. Treat the budget as the point where new calls stop, and expect the list cost to grow until the open scripts and calls finish.